`examples/managed-agents/quickstart` is a directory in `anthropics/terraform-provider-anthropic`, the GitHub repository of the Anthropic Terraform provider (beta). Anthropic's getting-started configuration for the provider is based on this example. That configuration creates a Claude Managed Agents environment with limited networking and an agent whose web search and web fetch tools are turned off. It also defines outputs for the agent ID and the environment ID, which a session needs.